**Q: The Pitch Agent's Content Mapping Reference lists what goes on a market definition slide and a TAM slide. If my template is laid out differently, the template wins, yes?**

Yes. The Content Mapping Reference, a file of the pitch-deck skill in Anthropic's `anthropics/financial-services` repository, does give data requirements for common slide types, among them market definition slides and market sizing / TAM (total addressable market) slides. It presents these as typical requirements, not fixed rules, and adds a caution: "Your specific template may vary—always follow the template's actual structure." The lists describe what such slides usually contain and what data they usually need, while the real layout of the template being filled in decides what actually goes where.